**Request body comparison for prefix changes**

Request body comparison finds edits that break Claude's preserved thinking, where each thinking block is checked against the content before it, when no error explains the edit. It has two forms. With a proxy or library that isn't yours between you and the Claude API, compare what it sends with what you sent. With only a suspicion, and no Claude Code involved, capture the bodies of a conversation that includes a compaction or a tool change, then compare each body with the one before, leaving out its new turns.